A team may want Claude to follow the same rules every time it works in their Slack channel: which tone to use, which topics are in scope, which matters go to a person, and which things stay off limits. Those rules should also prevail over whatever Claude Tag has saved in the channel's memory. The place for them is the `Channel instructions` field on the channel's Configure page, which ranks above channel memory and is read in each session there.